`managed_auth_distinct_user_count` appears on rows from Get Connector Usage (`GET /v1/organizations/analytics/connectors`), a beta Claude API endpoint for Claude Enterprise organizations that requires the `read:analytics` scope. It counts distinct users whose connector use ran on Enterprise Managed Auth, meaning an organization-managed credential provisioned through the organization's identity provider. The value is read from the token record that each request used. Its companion, `individual_auth_distinct_user_count`, counts distinct users whose use ran on their own individual credential, connected through their own consent flow. Either field can be null.